**Tying the report's outline to the model**

So that the research loop can fill in what the model's parameters depend on, a trial forecast's report is outlined as a set of questions. There are 4-7 of them, fitted to the specific trial, and anything the model would not use is excluded. Every entry has three parts: a snake_case `id`, a `title` and a `question`. These entries are the analytical `sections` that `forecast_scope.md`, the scoping prompt of the Clinical Trial Forecast skill in anthropics/life-sciences, has Claude place under `report` in `project.json`.